A freelance developer's scan has turned up a password written directly into a client's code. She wants to send the results to the client without passing the password along in them.

The Claude Security plugin for Claude Code takes two steps here. Neither `CLAUDE-SECURITY-RESULTS.jsonl` nor `CLAUDE-SECURITY-RESULTS.sarif` quotes the source line of a hard-coded credential finding, since that line is the credential. File, line and symbol locate it instead. Then, once the files are written, an agent replaces each credential value it finds in the report, the JSONL and the SARIF log with `[REDACTED]`.

This redaction is a model's best effort, not a guarantee, so she should look over the files before sharing them. If the redaction fails, or reports a file it could not clean, the scan says so.